The inventory-planner skill in Anthropic's small-business plugin corrects sales velocity, an item's units sold per day, for periods when the item was out of stock. Those days are left out of the denominator:

```
velocity = units sold ÷ days the item was actually available
```

Its reasoning is that days with zero stock are not days of zero demand. The skill warns that failing to make this correction permanently under-orders exactly the items that keep running out.